**Q: How do we know our modernization certificate is good enough?**

Ask the people who will review and promote changes, along with the developers, user groups, and business leads who depend on the codebase, whether they would be comfortable merging on the certificate's evidence alone. Anthropic's guide "How to prepare for AI-driven code modernization projects" (September 23, 2026) offers that question as a good check on a finished certificate, which is the set of conditions every modernization change must meet. The answer affects the next step too. If those people see their own bar reflected in the certificate, the promotion policy, the tiered review path that sets how deeply humans review each change, can be lighter.